**Decision guide: does the Parcel plugin fit your job search task?**

A job seeker browsing the Claude marketplace can check Parcel against the task at hand. Parcel is a plugin for organizing a job search, and the answers below follow what its marketplace listing says it does.

*You are weighing several openings against each other.* Parcel's listing names comparing job roles as one of its uses.

*You need a resume or cover letter that suits a particular application.* Tailoring resumes and cover letters is the second use that the listing gives for Parcel.

*You have an interview coming up.* Interview preparation is the third activity in Parcel's description.

*You want to know what information the plugin works from.* According to the listing, Parcel uses your saved career profile and job details.

*You want to know who built it.* The listing credits Simon Ho as the maker of Parcel. It also shows the label "Anthropic verified".

For example, someone choosing between two roles could use Parcel to compare them, tailor a resume and a cover letter for the preferred role, and then prepare for its interview. Each of those steps matches a use that the Claude marketplace listing describes for Simon Ho's plugin.